`group.type` replaces `group_type` in rate limit responses from Anthropic's Admin API on API version `2026-10-21`. The change covers listing organization rate limits, listing workspace rate limits, and setting a workspace's limits. The old field is simply missing, with no error. Only responses change: the `group_type` query parameter works as before, as in this Python SDK call shape.

```python
client.beta.organization.rate_limits.list(model=..., group_type=...)
```